`IZoomVideoSDKAudioSender`, `IZoomVideoSDKVideoSender` and `IZoomVideoSDKShareSender` are the raw data senders of the Zoom Video SDK for Windows, for audio, video and share respectively. The "Senders" group in the partner-built Zoom plugin's class list, kept in the anthropics/knowledge-work-plugins repository, has five entries in total. The remaining two concern share audio: `IZoomVideoSDKShareAudioSender` is the share audio sender and `IZoomVideoSDKShareAudioSource` is the share audio source.